At a trade conference, attendees ignore the event app's assistant during 40-minute talks, then flood it in the breaks. The first wave after each talk bumps into the Claude API's input-token rate limit, since every question carries the long program and venue guide.

Keeping the prompt cache entry alive across those quiet stretches helps with throughput as well as cost. On the Claude API, cache reads don't count toward input-token rate limits on most models, with Haiku 3.5 as the documented exception. If the guide is still cached when the break begins, those tokens arrive as reads.

For a 5-60 minute gap, the guide's block can carry `"cache_control": {"type": "ephemeral", "ttl": "1h"}`. On Claude Fable 5.2, Claude Fable 5.1 and the Mythos counterparts, a `max_tokens: 0` keep-alive on the 5-minute TTL is usually cheaper, unless pauses regularly approach an hour.